**Can I tell which AWS identity sent a message to a Managed Agents session on Bedrock?**

Check `sent_by` on the returned event. In the example response of the beta Send Events endpoint on Amazon Bedrock (`POST /anthropic/v1/sessions/{session_id}/events`), the `user.message` in `data` names an AWS IAM role as its sender:

```json
"sent_by": {
  "arn": "arn:aws:iam::111122223333:role/ExampleRole",
  "role_id": "AROAEXAMPLEID",
  "type": "role_actor"
}
```

The `type` value for this role is `role_actor`. The `arn` field gives the role's Amazon Resource Name, and `role_id` gives its ID. The account number, role name and ID shown are sample values, and this example illustrates the IAM role case only.